A student contributing a small fix to Anthropic's official C# SDK types "fixed the thing" as a commit message, then pauses, wondering whether the wording matters in this project.

It does, because the messages feed automation. In the anthropic-sdk-csharp repository, Conventional Commits drive release-please and the changelog. A Conventional Commit begins with a type, optionally followed by a scope in parentheses. The repository's CLAUDE.md guide lists examples of the types in use:

```
feat(scope):
fix(scope):
chore
docs
refactor
```

For a bug fix, the student starts the message with `fix`, puts the affected area in the parentheses in place of `scope`, and describes the change after the colon. A documentation-only change would use `docs` instead.